Event listings do not always name a venue, and a Claude structured outputs schema has to allow for the gap without losing values. Rather than leave `venue` optional, good practice on any model is to require every property and let the ones an input might lack be empty:

```json
"venue": { "type": ["string", "null"] }
```

The cost falls on Claude 5.5 and earlier models, where the limit on union types counts properties like this one. The pattern is required properties that allow `null`.